A compliance manager completed his setup some time ago, but his answers were saved in an older location, and he worries that he will have to enter them all again.

The `cold-start-interview` skill of the `regulatory-legal` plugin in anthropics/claude-for-legal migrates such a file. It has Claude look at the old cache path:

```
~/.claude/plugins/cache/claude-for-legal/regulatory-legal/*/CLAUDE.md
```

If a populated CLAUDE.md is there, meaning one with no `[PLACEHOLDER]` markers, and none exists at the config path, Claude copies it to:

```
~/.claude/plugins/config/claude-for-legal/regulatory-legal/CLAUDE.md
```

The skill also tells Claude to let the user know what was migrated, so the manager hears about the copy. Both conditions apply: the old file is populated, and the config path has no CLAUDE.md yet. This check is part of the first step when he runs `/regulatory-legal:cold-start-interview`.